**Q: What does the next-steps plugin do?**

next-steps is a plugin in the anthropics/claude-plugins-community GitHub repository, which is marked deprecated. After each turn, it suggests up to three prompts you might send next and shows them above the input box. The plugin's README gives this example of the display:

```
next:
  1: run the tests you just wrote
  2: do the same for the settings page
  3: /code-review high
  0: dismiss
```

Three is the upper limit, so a turn can end with fewer suggestions. Picking one places it in the prompt box as a draft, and sending it remains up to you.